# Questions and answers: the audit, upkeep and spending in the single agent loop kit

**Will the kit try to remove every subagent?**
No. The single agent loop kit (anthropics/single-agent-loop-kit) begins with an audit that gives each subagent a verdict: fold, merge, call as a tool, or keep. Its README counts independent verification, parallel research across fresh contexts, and work that reads far more than the main agent needs afterwards as good reasons to keep one. Where subagents earn their context in those ways, the kit is not needed, and the README says the audit will report that.

**What does the audit cost?**
It reads code, so it costs what a Claude Code session costs.

**Where does further spending come from?**
Eval runs call your model for every task, rep and version. For that reason the single-agent-loop skill stops to ask before each paid run and offers a token estimate drawn from runs it has already measured. The README's suggested starting size is ten tasks with two or three reps.

**How are outdated instructions found?**
Step 5, upkeep, shrinks the prompt, prunes skills and settles ownership. To locate instructions written for older models it uses an existing Claude Code command:

```
/claude-api prompt-audit
```

**When is spend trimmed?**
The kit leaves that until the design has settled, and then hands the job to another Claude Code command:

```
/claude-api cost-optimize
```